A tag key for Claude projects, such as a cost code, can be switched between taking any value and taking only the values on its own list. To learn which mode a key ended up in, look in the Compliance API feed (`GET /v1/compliance/activities`) for a `claude_project_tag_key_updated` activity whose `action` is `"allowed_values_changed"`. Such an activity holds the new mode in `allowed_values_type`: `"list"` for list-only values, `"any"` when values off the list are accepted, or `"unspecified"`. Activities of this type with any other `action` do not carry the mode.